An engineer building a computer-use agent that fills in supplier order forms wants shorter strategic advice but isn't sure where the request belongs. The agent relies on the advisor tool (beta, type `advisor_20260301`) in the Claude Messages API, in which a lower-cost executor model asks a higher-intelligence advisor model for a plan.

Of the placements Anthropic tested, a line in the user message trimmed advisor output most effectively:

```text
(Advisor: please keep your guidance under 80 words. I need a focused starting point, not a comprehensive plan.)
```

It works because the advisor reads user messages as quoted context and responds best to being addressed directly. The people using the form agent never need to type it: the agent framework can add the line as a prefix a single time and leave it in place. The word count is a soft limit that the advisor may exceed.